An employee-onboarding agent's prompt describes its helper from a distance: "the senior model gives short answers." The guidance still runs to many paragraphs.

The wording is the likely problem. With Claude's advisor tool (`advisor_20260301`, a Messages API beta), an executor such as Claude Sonnet 5.6 consults an advisor such as Claude Opus 5.6. The advisor receives your system prompt and user messages as quoted context about the executor's task, and it follows lines that speak to it directly much more reliably than third-person descriptions. Of the placements Anthropic tested, the user message was the most effective:

```text
(Advisor: please keep your guidance under 80 words. I need a focused starting point, not a comprehensive plan.)
```

Have the agent framework prefix this once and leave it there. The word limit is soft, and the advisor can exceed it.